**Q: Got "still unresolved:" followed by a few plugin names in Claude Code. It doesn't say why. Now what?**

`... still unresolved: <names>` tells you that the named dependencies aren't met, and you look up the specific error for each one separately. Run this in your shell:

```shell
claude plugin list
```

Then handle each error according to its wording. For example, `Dependency "<dep>" is not installed` calls for `claude plugin install <dep>@<marketplace>`, `Dependency "<dep>" is disabled` calls for enabling the dependency, and `Requires "<dep>" <range>, installed <version>` calls for updating it to a version in the range. For those three errors, uninstalling the plugin that needs the dependency is also an option.